# Comparison: Firecrawl Support Before and After Claude Tag

Anthropic's case study on the software startup Firecrawl contrasts how its support work ran before and after the company adopted Claude Tag, Anthropic's agent for team channels.

| Aspect | Before Claude Tag | With Claude Tag |
|---|---|---|
| Tool | Support had Firecrawl's own Claude-powered bot. | Work moved to Claude Tag one workflow at a time from late June 2026, and the bot was kept only for jobs wired into the support system. |
| Slack threads | The bot couldn't read a whole thread and post its work back for the team to steer. | Claude Tag does both. |
| Internal tool requests | Each request added one more handoff before a customer got an answer. | Support engineers take their own tool requests to a merged fix in a single thread. |

Firecrawl also doesn't have to maintain the sandboxes that Claude Tag runs in.

The earlier arrangement, in which most AI work sat in private sessions, cost support more than any other team. Answering one customer can require code knowledge, account context and product history, so an engineer had to stop and reconstruct the problem every time.

One request shows the later pattern. Micah Stairs, Head of Support Engineering, wanted his team's admin panel to look up teams by slug, a short text identifier, and he asked Claude for it. Gaurav Chadha, a Developer Support Engineer, tested the resulting pull request and found that generated default slugs also had to work. Claude revised that same pull request, and it merged about three hours after the original request without leaving the conversation.

Cofounder and Chief Growth Officer Eric Ciarla summarized the change: "A teammate can start an investigation in Slack and leave the working context visible for someone else to steer. The AI session can become part of a team handoff."